**Q: I put hooks, `env`, and a `Bash(npm *)` rule in our Claude apps gateway policy. I figured they apply everywhere in Claude Desktop, Cowork included?**

They don't. From a gateway policy's `cli` or `code` block, the configuration that Claude Desktop receives carries the model allowlist, disabled tools, and egress allowlist. The block's other keys, including hooks, `env`, and scoped permission rules like `Bash(npm *)`, reach Claude Code clients that sign in through `/login`. When the keys are under `code`, they also reach the Claude Desktop Code tab's session, provided the conditions for the Code tab hold. Cowork and Chat sessions don't receive them.